Review season is approaching at a marketing agency, and a department manager asks the IT admin whether data about Claude usage could help rank her staff and decide on promotions.

The admin declines to use Claude's smart reports for that. Smart reports, which Anthropic announced in beta for Enterprise plans on September 10, 2026, show the work getting done with Claude, what it costs, and where sessions run into friction. Anthropic states their purpose and limit directly: "Reports are for understanding adoption. They aren't designed and should not be used for evaluating individual performance or making employment decisions."

Ranking employees and choosing promotions fall under both of those excluded uses. What the admin can offer the manager is a report on her team's adoption of Claude, including which repeated patterns are worth packaging as shared skills.